**The Elicitation hook in Claude Code**

An Elicitation hook is a Claude Code hook that runs when an MCP server requests user input in the middle of a task. It has four possible responses: answer the request on the user's behalf, decline it, cancel it, or leave it to the interactive dialog that Claude Code shows by default. For the first three, the hook exits with code 0 and prints JSON containing a `hookSpecificOutput` object with an `action` field. The MCP server gets that answer directly, and no dialog appears.